The Analysis Best Practices Guide in Anthropic's warehouse skill skeleton (June 3, 2026) lists seven practices for Claude to follow during execution:

1. Clarify the ask before querying.
2. Show your work (filters, inclusions/exclusions, freshness).
3. Clarify denominators.
4. Consider sample bias.
5. Connect to business impact.
6. Run adversarial SQL review, marked mandatory.
7. Report with provenance, a footer stating where the answer came from.